Carta Healthcare, maker of the Claude-powered clinical data abstraction platform Lighthouse, takes a clinical abstractor's explanation of an extraction problem, turns it into a revised prompt, and ships it the same day. Anthropic's article of April 8, 2026, in the series "How startups build with Claude," credits this speed to the company's early priority on context engineering. That term refers to the work of deciding what information a model is given, what is excluded, and in what sequence.